When `diligence-issue-extraction`, a skill in Anthropic's claude-for-legal corporate-legal plugin, hands findings to `closing-checklist`, it covers more than third-party consents. Five kinds of pre-closing action qualify: shareholder votes or other corporate approvals; regulatory filings and approvals; counterparty consents, whether change-of-control, anti-assignment or triggered by a most favored nation (MFN) clause; releases, terminations or pay-offs, including employment releases tied to change of control, payoff letters and lien releases; and escrow or holdback mechanics, such as an indemnity escrow, an R&W insurance deliverable or a holdback tied to a specific issue.